**Safety Case and Transcript storage**

**Safety Case and Transcript storage** is an optional setting on a Claude Platform workspace that uses Enterprise Frontier Safeguards (EFS, beta). It sets where Anthropic sends Transcripts and Safety Cases, the material meant for your team to read. You can select your bucket here in the Claude Console during setup or later. If the setting stays at **Not copied to your storage**, your team gets Safety Cases only if your organization has access to the Safety Cases API.